**"The page parameter is not a valid cursor for this request."**

I save paging tokens to a database between runs, and now the Claude Compliance API local session list gives me this 400. What could have gone wrong?

**Answer:** The endpoint couldn't decode your `page` value. Both paginated endpoints for local sessions (sessions that run on users' machines), the list and the messages endpoint, return that `invalid_request_error` message in this case. Causes include a token that was truncated or altered after you stored it, one issued by a different endpoint, and one issued under a different parent organization. Compare the stored string with the original to see whether storage shortened it. Then resend the unmodified `next_page` value from the previous response to the same endpoint, and the same session, that issued it.